Each month a gym owner spends hours working out membership retention in spreadsheets. She would hand the job to Claude, but she doesn't know how to trust the numbers. The delegation diligence loop addresses this by systematically testing AI's analytical ability against data she already understands.

The loop starts with delegation. She identifies the specific analytical task she does regularly, the retention analysis, and finds past data for which she already completed it. She then works with Claude to reproduce that analysis, evaluates what works and what doesn't, refines her approach and tests again.

There are two possible outcomes. If Claude can match her known results, she knows how to use it and can trust it for similar future tasks. If it can't, she has learned that this is a task she shouldn't delegate.